Before touching a payment module, Grace, a senior engineer, wants to see how Claude intends to restructure it. Her habit has been to write "don't change anything yet" at the top of each prompt and hope it sticks.

Claude Code has two tools built for designing first. `EnterPlanMode` has Claude design an approach before coding, either in plan mode or in a sidebar. When the design is ready, `ExitPlanMode` presents the plan for approval and exits plan mode. For Grace, that means Claude works out how it would split the module and then puts the plan in front of her to approve. Both names are exact tool strings, so she can also reference `EnterPlanMode` and `ExitPlanMode` in permission rules, hook matchers or a subagent's tool list.